**What exactly is the Euromonitor Passport entry in the Claude marketplace?**

Euromonitor Passport is a connector listed among the plugins in the Claude marketplace. Its purpose is to bring Euromonitor International's global market intelligence into Claude, and the listing's tagline reads "Global market intelligence from Euromonitor Passport". Passport is the Euromonitor subscription product whose proprietary data and expert analysis the connector draws on. Once the connector is added, a user can put market questions to Claude in natural language and receive answers grounded in that Passport material. An active Euromonitor Passport subscription covering the relevant industries and geographies is required.